**I'd like to draw an empty chat bubble just before a Managed Agents reply starts appearing. Does the stream tell me something is coming?**

Yes, provided the connection opted in to live previews with `event_deltas[]`. In Claude Managed Agents (beta), a preview begins with an `event_start` event. Its nested `event` object gives the `type` and `id` of the upcoming event:

```json
{"type": "event_start", "event": {"type": "agent.message", "id": "sevt_01abc..."}}
```

Look at the inner `type` before you draw anything. For `agent.message`, `event_delta` events with incremental text follow, so a bubble makes sense. For `agent.thinking`, no deltas follow. Store the inner `id`, because the deltas and the final buffered event refer to the same value.